Thoroughness and response time trade against each other in the Claude Messages API: asking the model for more effort may produce deeper analysis, at the cost of a longer wait. A request picks its level from `low`, `medium`, `high`, `xhigh` or `max`. That choice goes in the optional `effort` field of `output_config` in the body of `POST /v1/messages`:

```json
{"output_config": {"effort": "xhigh"}}
```